**What steps does `/plugin-dev:create-plugin` go through, in order?**

This command from Anthropic's plugin-dev toolkit builds a Claude Code plugin in eight phases:

1. **Discovery** establishes the plugin's purpose and requirements.
2. **Component Planning** determines which skills, commands, agents, hooks and MCP (Model Context Protocol) pieces are needed.
3. **Detailed Design** specifies each component and resolves ambiguities.
4. **Structure Creation** sets up the directories and manifest.
5. **Component Implementation** creates each component using AI-assisted agents.
6. **Validation** runs plugin-validator and component-specific checks.
7. **Testing** verifies that the plugin works in Claude Code.
8. **Documentation** finalizes the README and prepares for distribution.